The Stripe connector in Claude Tag links Claude to a Stripe account so that Claude can answer billing and subscription questions. The ability follows the connector: it works in any channel where the Stripe connector is on. An admin sets it up under **Organization settings > Claude Tag > Claude's connectors**, using a key created in Stripe.